Rafael runs a bicycle repair shop and has three decisions on his mind. He wants to stop one weak campaign, pick the better of two photos he is testing, and decide whether leads are really getting pricier.

Each decision has its own minimum in the diagnostics reference of the ad-manager skill, part of Anthropic's Small Business plugin:

- Pausing a campaign needs 30 days or 50 results, whichever comes first.
- Declaring a creative (one version of the ad) a winner needs 1,000 impressions and 15 results per variant.
- Calling a cost-per-result trend real needs 3 consecutive weeks in the same direction.

The minimums exist because small accounts produce noisy numbers. If Rafael's weak campaign has run 12 days with 8 results, it meets neither pausing condition. A photo with 1,400 impressions and 6 results is not yet a winner, and two costlier weeks are one short of a trend.